**Reading or replacing the IP allowlist from Java**

Reading the IP allowlist, or replacing it, became possible through the Anthropic Java SDK on 2026-12-09. Developers working with Claude Tag Bundles received endpoints for repositories and for plugins on the same date, and the Admin API was extended with three resources: Connectors, Connector Requests and Connector Request Blocks. The release that carried all of this was anthropic-sdk-java 3.19.0.